**Catching every protected or old-format upload takes more than the label reason (Inference hooks)**

A rule meant to spot all encrypted files, or all older binary Office files, will miss some if it looks only at why a Microsoft Purview label couldn't be read. In Inference hooks file checks (beta, Claude Enterprise), an older Office file with a readable label is reported to the AI security server as `found`, and not all encrypted or rights-protected files are flagged as such. The two values with these gaps are `legacy_binary` and `encrypted`, which appear as `reason` when `sensitivity_labels.type` in the upload request (the file frame) is `unreadable`.